**Q: I'm new to this. I made a fresh project folder and want to test my history sidebar with the Claude Agent SDK, but I haven't chatted with the agent yet. Where do the sessions come from?**

They come from conversations that already happened. The Claude Agent SDK's session management functions (Python `claude-agent-sdk` v0.1.51 or later) read transcripts that `query()` or the Claude Code CLI has already written. Until a conversation has run for that project, there is nothing to list or browse. Run a few short `query()` calls first, with the `cwd` option of `ClaudeAgentOptions` set to your project folder, and then call `list_sessions(directory=...)` on that same folder to see them.